# What to guard and what to share in a Linked billing app

Engineers joining a Linked billing project often ask which values are sensitive. Linked billing is the Claude API beta feature in which customers pay for a product's Claude usage through their own organization, and the product is registered as an OAuth app in the Claude Console.

| Item | Purpose | Handling |
|---|---|---|
| Client ID | Names the app | Public |
| Client assertion | Proves that a request comes from the app | Protect it and keep it short-lived |
| Match settings | Decide which tokens are accepted | Keep them narrow |

**The client ID** begins with `clid_` and is shown at the top of the app's Console page. It goes in every request to Anthropic's authorization server, `auth.claude.com`, including the redirect that takes a customer to the approval page. Seeing it in a browser is no cause for alarm.

**The client assertion** is a JWT that the developer's identity provider issues to the back end. A stolen one works for the thief until it expires. Its lifetime therefore stays short and inside the issuer's maximum, which is 1 hour unless set otherwise.

**The match settings** are the **Subject pattern**, tested against a token's `sub` claim, or the claim conditions under **Advanced match options**. Any token from the identity provider that satisfies them is accepted by `auth.claude.com`, so they should admit no more than the back end needs.

The client ID and client authentication are two of the results of a finished setup. The others are an operator service account, a default workspace, and a choice about whether the app gets refresh tokens.